TreppMCP, Trepp's commercial real estate and structured finance connector on the Claude marketplace, lists 16 tools. In the order that its marketplace page shows them, they are:

```
get_bonds
get_comparables
get_deal
get_entity
get_financials
get_leases
get_loans
get_proforma
get_property
get_usage_summary
get_articles
get_bond_pricing
get_portfolio
get_market_data
search_bonds
search_properties_loans
```